Why would a retry deadline be shorter than the wait for an answer? A developer of an escape-room puzzle generator asks this while adapting Python code that renews each venue's Claude credentials.

The code is Anthropic's full refresh sample for Linked billing, in the Claude Platform OAuth beta:

```python
import httpx2  # comes with the Anthropic SDK

REQUEST_TIMEOUT = httpx2.Timeout(10, connect=2)
SECOND_REQUEST_DEADLINE_SECONDS = 4  # keep this under the 10-second read timeout
```

It allows 2 seconds to reach `auth.claude.com` and 10 seconds for an answer, and it sends a second request only within 4 seconds of the first. A repeated refresh token must arrive within 30 seconds of being replaced, and 4 seconds leaves time for that. Because the deadline also falls inside the 10-second wait, it has already passed when a read timeout fires, so a request that timed out, and might still be running, is never sent again.